Kofi, who runs a bike repair shop, gets dozens of receipts, newsletters and shipping notices a day. He doesn't want to read them, but he does want to be sure nothing in that pile was waiting on him. In the digest written by the inbox-manager skill of Anthropic's Small Business plugin, these emails go into the "Handled" part, which is a single count with categories rather than an item-by-item list. The skill's worked example shows 48 handled emails as "26 receipts · 11 newsletters · 7 shipping · 4 platform notices".

The section ends with a fixed suffix so that the owner knows what "handled" means: "filed and archived — nothing needs you; ask to see any category." If Kofi wants to look at the receipts, he can ask for that category.